**Q: I've written a lot of Claude Code slash commands, and my habit is to start bare and add frontmatter fields only when a command needs them. Does that match the plugin-dev advice?**

It does. "Start minimal" is the first of seven best practices summarized in the frontmatter reference of the plugin-dev plugin's command-development skill: add frontmatter only when needed. The other six are:

- Always use `argument-hint` when a command takes arguments.
- Use the most restrictive `allowed-tools` that works.
- Pick the right `model`: `haiku` for speed, `opus` for complexity.
- Use `disable-model-invocation`, which makes a command manual-only, only when necessary.
- Write clear descriptions so commands are discoverable in `/help`.
- Test thoroughly to verify that the frontmatter works as expected.